`phone_recording:master` is a Zoom classic OAuth scope described as "View and manage subaccounts' call recording information." In the classic OAuth scopes reference of the Zoom plugin's oauth skill (anthropics/knowledge-work-plugins), it is associated with five APIs: Get user's recordings, Get call recordings, Get recording by call ID, Download a phone recording and Download a phone recording transcript.